**Q: I'm putting together a timeline of MCP history. What schedule was planned for rolling out the SDK tiers?**

The implementation plan in SEP-1730, the Model Context Protocol (MCP) SDK tiering proposal created on 2025-10-29, listed five items, and three of them had timing:

- Finalizing the simplified conformance test suite was scheduled for Nov 4, 2025.
- SDK maintainers were to self-assess and apply for tiers by the plan's date of Nov 14, 2025.
- Initial tier assignments were due before the November spec release.

The other two items, implementing full compliance tests and implementing automatic issue tracking analysis for SDKs, were listed without dates. These were planned dates rather than a report of completion, and the proposal, now Final, is preserved as a historical record.